**Q: Can I load my catalog and a read-only config together in the MCP Inspector, or add one more server command on the end? Maybe the CLI is more lenient than the web client?**

Neither combination works. `--catalog` (the writable server list) and `--config` (a read-only config file) are mutually exclusive, and the web, CLI and TUI clients all reject a command that passes both. Each flag also carries the same meaning in all three clients, so switching clients changes nothing here. Neither flag combines with an ad-hoc target, meaning a single server named directly by command or URL. Choose one source of servers per run:

```bash
mcp-inspector --catalog ./mine.json
mcp-inspector --config ./theirs.json
mcp-inspector node build/index.js
```